Claude Cowork is on by default for Team and Enterprise organizations, and organization owners can disable it manually. The exception is an organization that has enabled HIPAA: there, Cowork is off by default. An Owner of such an organization can turn it on in Organization settings > Cowork, at claude.ai/admin-settings/cowork.